**Q: I'm new to all this. Claude seems great on popular subjects, so why might it get shaky when I ask about some little-known researcher's papers?**

The reason lies in how AI assistants like Claude learn. They read huge amounts of text from the internet and become very good at figuring out which words or ideas typically come next, a bit like your phone suggesting the next word as you type. Most of the time this works well.

An obscure subject, such as specific papers by a relatively unknown researcher, leaves the AI without enough information to draw from. It tries to be helpful and takes a guess, and sometimes that guess is wrong. Made-up answers like these are called hallucinations.